After a conference talk, the technical lead at a greenhouse-automation vendor wants to run agents on a server that her own team operates, with model calls sent to the company's cloud provider. She isn't sure how to get started or whom to ask.

The product that fits is self-hosted Claude Managed Agents, whose server can send model calls to the Claude API, Amazon Bedrock, Claude Models on Google Cloud (Google managed), Microsoft Foundry, or a model gateway that you run. Access is granted on request, and the request goes to your Anthropic account team.

Before writing to them, she can find out whether a colleague has already done so. Someone who belongs to a Claude Console organization that has access signs in to the Claude Console at https://platform.claude.com and switches to that organization.